**The other side's letter cites a handful of cases and statutes. Will the `demand-received` skill tell me whether they're still good law?**

No. Validating cited law is on the list of things that the `demand-received` skill, part of Anthropic's claude-for-legal litigation-legal plugin, does not do. It flags the citations in an inbound demand so that you can run them through a citator to verify that they are good law, or check them with outside counsel.

The skill states its reason directly: "Inventing legal analysis on inbound demands is malpractice exposure." In the triage document, each citation from the sender carries an inline flag asking a subject-matter expert to check it:

```
[SME VERIFY: applicability / currency / jurisdiction]
```